Port `587` is where a self-hosted Claude Managed Agents server reaches its SMTP server when no other port is configured. If your SMTP server uses a different one, the number doesn't go in the host value, because `mail.host` is written with no port. It has a setting of its own, `mail.port`, whose environment variable is `CMA_MAIL__PORT`.